**Why does the output format matter more now?**

*My tool's description covers its inputs thoroughly and says nothing about what comes back. Fine for programmatic tool calling?*

Add the output. With programmatic tool calling on the Claude API, Claude deserializes your results in code, along these lines in Python:

```python
file_info = json.loads(await get_file_info({"path": path}))
if file_info["size"] < 10000:
    content = await read_full_file({"path": path})
```

That script relies on the result being JSON with a numeric `size` field, so document the JSON structure and field types in detail. Return structured, machine-readable data such as JSON, and keep responses concise by including only the necessary data, which holds processing overhead down.